**Can I put a `redacted` block in a user message to blank out part of it? And where's the field that says what was removed?**

No, and there is no such field. In Claude Managed Agents (beta), the block is a placeholder for content withheld by Anthropic model policy, and this is all that it contains:

```json
{"type": "redacted"}
```

It carries no other fields, so you get neither the withheld text nor a description of it. Redacted blocks appear only in content that the platform emits, as part of the message content in agent events. If a user event includes one, the API rejects it with a 400 error. Your parser should accept the block when reading agent events, and your sender should never include it.